In the logs of a fleet-maintenance chatbot, almost every refused call to `/v1/chat/completions` has a request ID. The blank rows all belong to one kind of failure: a trucking company's access token was rejected.

This is a special case in linked billing, the Claude Platform OAuth beta for billing a customer's Claude organization. Refusals on `/v1/chat/completions` normally put the ID in `x-request-id` and the error type in `error.code`. A `401` for an access token doesn't follow that pattern. It has the `/v1/messages` error form and the `request-id` header on both `/v1/messages` and `/v1/chat/completions`.

The chatbot's logger should read `request-id` for this `401`, and its parser should accept the `/v1/messages` form there. This `401` has no linked billing error code, so the HTTP status and `error.type` are the fields that identify it.